An error that people discover too late pushes them to adopt new habits of discernment when they work with Claude. This link between late-caught mistakes and new habits emerged when 129 Claude Academy participants described how they practice discernment. It appears among the findings of "Anthropic Education Report: How people check Claude's work".